# Code review: a helper that hands Claude Code sessions to Claude Desktop

The submitted script is meant for a whole team, including members who use API keys through an LLM gateway. Its author also plans to capture Desktop's reply in a nightly job.

```bash
SESSION_NAME="billing-refactor"
claude --desktop --resume "$SESSION_NAME"
```

**1. Pass an ID, not a name.** Neither a session name nor a transcript path works here. Use the ID that `/status` shows:

```bash
claude --desktop --resume <session-id>
```

On success, Claude Code prints `Opening session <session-id> in Claude Desktop` and exits. For the latest conversation in the current directory, `claude --desktop --continue` avoids the ID altogether.

**2. State the preconditions.** Opening an existing CLI session with these flags is for Claude subscriptions. Claude Code also leaves a session where it is when another terminal has it open or it is still running in the background.

**3. The gateway users are excluded.** The `--desktop` flag shares the requirements of the `/desktop` command. With a Claude Console account or API key, that command needs Claude Code v2.1.347 or later, or v2.1.339 or later with feature-flag fetching on, and it isn't available through an LLM gateway. Third-party providers and Claude apps gateway sessions don't have it at all.

**4. Keep the nightly job in the CLI.** Desktop is interactive only, so `--print` and `--output-format` have no equivalent in the app.

**5. Tool limits don't travel as flags.** Desktop has no per-session version of `--allowedTools` or `--disallowedTools`. Permission rules in settings files still apply to Desktop sessions, so put the limits there.